So that colleagues could query one partner's personal CRM, the venture fund Airtree has it linked to Claude Cowork by a custom MCP. Two Claude products are involved: Claude Code was used to build the CRM, and Cowork is what it connects to for the rest of the team. The builder was Airtree Partner Jackie Vullinghs, who described the setup in an interview with Anthropic.